**Annotated exchange: three bash turns as JSON**

This walkthrough shows the JSON that passes between an application and the Claude API when the bash tool is in use. Nothing executes on Anthropic's side. Claude emits a `tool_use` block asking for an action, the application runs it locally, and the application replies with a `tool_result`.

The tool is declared once. From cURL, Python, TypeScript or Ruby it is a plain object:

```json
{"type": "bash_20250124", "name": "bash"}
```

Go expresses the same declaration through a union type:

```go
anthropic.ToolUnionParam{OfBashTool20250124: &anthropic.ToolBash20250124Param{}}
```

**Turn one.** Suppose `tool_use.input` arrives as:

```json
{"command": "ls reports"}
```

The handler looks for `restart` first and finds none. It treats the command as untrusted, runs it in an isolated environment, and sends back stdout and stderr combined.

**Turn two.** The input is `{"command": "make report"}`, and the run exceeds the handler's timeout. The failure goes back flagged as an error so that Claude can recover:

```json
{"type": "tool_result", "tool_use_id": "...", "content": "Command timed out", "is_error": true}
```

The text editor tool reports its failures in this same shape.

**Turn three.** The input is:

```json
{"restart": true}
```

Here the first check matches. The handler resets the shell session and returns a confirmation string such as "Session restarted".

Between these turns the API kept no shell state, because it is stateless. The application held the session open. It also ran whatever container or virtual machine enclosed that session, since Anthropic hosts no sandbox for client-side tools.